**`cleanupPeriodDays` (Claude Code setting)**

`cleanupPeriodDays` sets the retention period, in days, for Claude Code's local session data, meaning transcripts and other application files. The default is 30 days. A value of `7` cuts retention to seven days. When an organization places the key in managed settings, the highest-priority tier, developers cannot override it through their user or project settings; Claude Enterprise offers a native admin UI for defining managed settings.

```json
{
  "cleanupPeriodDays": 7
}
```